The Monday after a security team tightened its rules on MCP servers, the support channel fills with reports that tools have vanished from Claude Code. One developer checked `/mcp`, then `claude mcp list`, found no trace of a server she had used for weeks, and began suspecting her own setup.

This is how Claude Code treats a previously configured MCP server that policy blocks at startup: the server is missing from both `/mcp` and `claude mcp list`. The user gets no signal that policy is the reason. Administrators should therefore tell affected users which servers are blocked when rolling out a new restriction, such as a change to `allowedMcpServers` or `deniedMcpServers`. A short announcement naming the blocked servers would have explained the disappearance before anyone started debugging.